Juno, the AI health assistant for people with chronic illness, has two Claude-related results in its customer case study. Next-day retention increased 10% across 4,000 users after Juno used Claude's large context window to process its onboarding flow. Separately listed, conversions on the first conversation rose 3-4% after the company moved from Claude Sonnet to Claude Opus. The case study names these model families without giving version numbers.